**As a litigator, I'd like to know what the Lawtern plugin for Claude offers for contentious work. Which tasks does it cover?**

Contentious work belongs to the spory skill, which supports litigation and proceedings before authorities under Polish law. On the analytical side, it covers analysis of a statement of claim or another pleading and an assessment of chances. The procedural documents it lists are the response to a claim, the reply, the objection, the appeal and the statement of claim itself. It also covers case-file chronology, and that extends to criminal files. The name spory means "disputes" in Polish. Lawtern's marketplace listing states that answers are informational and do not constitute legal advice.